The required forward proxy settings for a Claude Enterprise MCP tunnel are something you request from your network team. They apply to the network's HTTP forward proxy, through which the tunnel stack's setup component and tunnel client can connect to Anthropic. One of them has no exceptions: whichever forward proxy you use, it must leave the connection free of any time limit and any size limit.